**`console.serve`: key, variable and default**

`console.serve` is the switch that tells a self-hosted Claude Managed Agents server whether to serve the console. Its default is `true`, so a server whose configuration never mentions the key serves the console. The key can go in the server's YAML settings file, which is `compose.config.yaml` under Docker Compose and the Helm chart's `server.config` value under Kubernetes. Its environment variable form is `CMA_CONSOLE__SERVE`. An edit to the settings file must be followed by a restart of the servers.